**Switching thinking off halfway through a threaded conversation**

Claude Sonnet 5 accepts both `"adaptive"` and `"disabled"` as thinking types, but a conversation can't move between them if its requests use `thread`. A message thread in the Claude API fixes the `thinking` configuration. Two exceptions remain open: `display`, which can go from `"omitted"` to `"summarized"` for instance, and `block_binding`, available with the `thinking-binding-controls-2026-08-01` beta.